A gardening-supply store's order assistant has begun getting refused requests, some time after a teammate cut off Anthropic's access to a bucket that looked idle. That bucket was the workspace's customer-owned storage under Enterprise Frontier Safeguards (EFS, in beta). Customers are free to remove Anthropic's access, but there is a consequence for Sealed Safety Data, the encrypted prompts, responses, and model reasoning that EFS requires the bucket for: requests in the affected workspace may be refused until access is restored. Restoring access is therefore the fix here. If the team really intends to end Anthropic's access, it should work through the steps titled "Stop using your bucket" in the order given. Those ordered steps are the removal method on both Amazon S3 and Google Cloud Storage.